**How do I list vaults from Google Cloud?**

*I use Claude through Google Cloud, the Anthropic managed option. What URL lists my vaults, and where does the workspace go?*

On Google Cloud (Anthropic managed), both the project and the workspace are part of the URL path. The beta List Vaults call goes to `claude.googleapis.com`, with `/v1/vaults` appended after `/invoke`:

```bash
curl https://claude.googleapis.com/v1/projects/$ANTHROPIC_GOOGLE_CLOUD_PROJECT/locations/global/workspaces/$ANTHROPIC_GOOGLE_CLOUD_WORKSPACE_ID/invoke/v1/vaults \
    -H 'anthropic-version: 2026-10-21' \
    -H 'anthropic-beta: managed-agents-2026-04-01' \
    -H "Authorization: Bearer $(gcloud auth application-default print-access-token)"
```

Set `ANTHROPIC_GOOGLE_CLOUD_PROJECT` and `ANTHROPIC_GOOGLE_CLOUD_WORKSPACE_ID` to your own values. The location segment is `global`. For authentication, the bearer token is the access token that `gcloud auth application-default print-access-token` prints.